**Questions and answers: when to listen to Claude API stream events in Python**

*Which events can a Claude API stream send?*
There are six stream event types: `message_start`, `message_delta` and `message_stop` for the message, and `content_block_start`, `content_block_delta` and `content_block_stop` for its content blocks. A content block is one part of the reply, for example text or a `tool_use` call.

*I want to show a heading whenever Claude begins a new part of its reply. Which event helps?*
Use `content_block_start`, which fires as each block begins and exposes the block's type. The increments of that block then come through `content_block_delta`, one per token or chunk, and `content_block_stop` fires when the block is done.

```python
with client.messages.stream(
    model="claude-opus-5-6",
    max_tokens=64000,
    messages=[{"role": "user", "content": "Compare two sorting methods"}]
) as stream:
    for event in stream:
        if event.type == "content_block_start":
            if event.content_block.type == "text":
                print("\n[Response:]")
        elif event.type == "content_block_delta":
            if event.delta.type == "text_delta":
                print(event.delta.text, end="", flush=True)
    response = stream.get_final_message()
```

*Should I append each delta to a list so that I have the full reply afterwards?*
No. With `client.messages.stream()`, the Python SDK already puts the text, the tool inputs and the usage together into the final message. Use events for live display and take the stored result from `get_final_message()`.

*Does that hold for `stream=True` too?*
It does not. Passing `stream=True` to `client.messages.create()` gives the raw event iterator, with no final message accumulated for you.